**A `temperature` of 1.0 as the sampling default in Claude API `2026-10-21`**

`temperature`, `top_p` and `top_k` can't be sent in Claude API version `2026-10-21`, yet their default values still govern sampling. Each request samples with those defaults, which include a `temperature` of 1.0. The result matches a `2023-06-01` request that omits the three parameters. Some models, such as Claude 4.7 and later models, already accept only the defaults, and those models sample just as they did before the version change.